A construction firm's spreadsheet add-on tries to walk through staff Claude course records by requesting "page 2", then "page 3". On top of that, a sort toggle in its toolbar changes the order halfway through the download.

Neither habit fits how the Admin API pages through Claude Academy enrollments. Each response from `GET /v1/organizations/academy/enrollments` contains `next_page`, and the following request sends that value as its `page` parameter. The filters and order must stay the same as in the request that produced it:

```text
GET /v1/organizations/academy/enrollments?order_by=updated_at&order=asc
GET /v1/organizations/academy/enrollments?order_by=updated_at&order=asc&page={next_page}
```

The loop ends when `next_page` is `null`, which signals the last page. For the add-on, that means passing along the returned value instead of a counter, and starting a fresh listing without `page` whenever the user flips the sort.